**Claude called `wait`, and the test run finished while I held that call. Answer the wait first, then send the output in a second request?**

Put both in one `user` message. With async tools on the Claude API, when Claude's last response has tool calls, a late result (the delayed output of an earlier call) goes in the message that answers those calls:

```json
{
  "role": "user",
  "content": [
    { "type": "tool_result", "tool_use_id": "toolu_02", "content": "A result arrived." },
    {
      "type": "tool_result",
      "tool_use_id": "toolu_01",
      "content": "227 passed, 1 failed: test_login"
    }
  ]
}
```

Here `toolu_02` is the wait call and `toolu_01` is the earlier async call. One case differs: a response with a server tool call or an MCP connector call that has no result yet has its own handling.